Tomás is setting up a tutoring app. Before writing a single saved note for his agent, he needs somewhere to put those notes, and he wants to check which such places already exist.

In the Claude API beta reference, that container is a memory store, the resource under which individual memories are nested. One path serves both of his needs, and the HTTP method decides the operation:

```
POST /anthropic/v1/memory_stores
GET  /anthropic/v1/memory_stores
```

The POST request is Create a Memory Store, and the GET request is List Memory Stores. Neither path contains an identifier. Tomás can send the GET first to see the existing memory stores, then send the POST to make a new one. Calls on one particular store use a longer path that adds `{memory_store_id}`.